Dr. Okafor, a research lab manager, is drafting a proposal for new equipment. She gave Claude a great deal of background earlier and suspects she has lost track of some of it, and she may be missing arguments altogether.

The Brainstorming step of the doc-coauthoring skill addresses both worries. This skill, published in Anthropic's anthropics/skills GitHub repository, instructs Claude in co-writing documents one section at a time. For each section, it tells Claude to generate 5-20 numbered options for what might be included, with the count depending on that section's complexity.

The skill names two things for Claude to look for: context the user shared that might have been forgotten, and angles or considerations not yet mentioned. At the end of the list, Claude is to offer to brainstorm more, so Dr. Okafor can ask for additional options if the first list falls short.